A planning lead at a broadcaster struggles with requests landing in the wrong place, work getting lost between teams, and issues reaching senior executives in a muddle. He looks for a peer that tackled the same trouble. Anthropic's customer story on Asana describes one: an unnamed global media and entertainment company that turned to Asana to streamline its workflows for roadmapping and planning projects. According to the story, the company improved C-Suite escalations, smoothed work handoffs, and automated request routing to the right projects and processes. The story presents this customer as an example of the impact of Asana's AI innovations, which Asana builds on Claude.